**Q: Where's the Verify button for my encryption key on Claude Platform on AWS? I want to test the key before using it.**

There isn't one. Claude Platform on AWS has no **Verify** step for customer-managed encryption keys (CMEK), so problems surface when you attach the key to a workspace. If attaching fails, print the key policy and compare it with the policy on the setup page:

```bash
aws kms get-key-policy \
  --region <REGION> \
  --key-id <KEY_ARN> \
  --policy-name default
```

For a failure that persists, open CloudTrail in the key's account and locate the denied `kms:` event. It records the calling principal, plus the encryption context for cryptographic calls. Correct the cause and click **Save** again.